A maintenance buyer writes to a fabricator with a paragraph of sizes and tolerances, no print, and a request for a binding price. The inside sales coordinator has to decide what can be promised.

The claude-for-manufacturing plugin's geometry estimate treats this as geometry path `A`: text specifications and no drawing. The model is built with the same calls as path C2, the path that generates a model from a drawing, but every dimension and tolerance is marked `from_text`. The `origin` field is `built_from_text` or `hand_entered`, and `drawing_revision_priced_to` is null because there is no drawing.

The limit on path A is strict. The estimate supports a ROM (a rough estimate) only, never a firm quote. On the strength of this estimate the coordinator can offer the buyer a ROM, but not the binding price.